Any advisor that works with a Claude Sonnet 5 or Claude Haiku 5.5 executor keeps working after the task moves to Claude Opus 4.6 or Claude Sonnet 4.6. That includes `claude-sonnet-5` and `claude-haiku-5-5` themselves. Each move also unlocks more: Opus 4.6 gains `claude-opus-4-6`, while Sonnet 4.6 gains both `claude-opus-4-6` and `claude-sonnet-4-6`. An Opus 4.6 executor cannot consult Sonnet 4.6. The executor is the model that performs the task and the advisor is the model that guides it, as defined by the advisor tool, in beta on the Claude API.